At a travel booking company, the agent sandboxes installed cleanly on Google Kubernetes Engine (GKE) last month. Today an engineer edited a value, ran an upgrade, and the chart refused it.

The Helm version is one thing to check. Self-hosted Claude Managed Agents installs from two Helm charts: `cma-server` for the servers, and `cma-sandboxes` for the dispatcher and sandbox pods. On GKE 1.36.3-gke.1767000 or later, Helm 4.0.0 through 4.1.0 should be avoided. With those versions the sandbox chart installs but can refuse a later `helm upgrade`, such as this one:

```bash
helm upgrade cma kubernetes/chart --namespace cma -f cma-values.yaml --wait
```

Because the first install succeeds, the problem can stay hidden until a change is applied. A team on those GKE versions picks a Helm release outside the 4.0.0 to 4.1.0 range before installing.